Tomás, a policy researcher, had been typing steadily in Claude for Government all day when it suddenly asked him to log in again. He had not stepped away, so inactivity could not be the cause.

A likely explanation is the maximum session length. An agency or organization using Claude for Government can set this limit in addition to the idle timeout, which ends a sign-in after inactivity. A session that reaches the maximum length expires even if it has been in use the entire time, and the browser tab or application then prompts for a new sign-in. Staying busy does not extend it. Tomás signs in again and carries on. He has nothing to clean up afterward, because sessions that expire under either limit drop off the **Sessions** list in the web portal automatically.